**I reran setup on my first Docker Compose host and it succeeded. What order do I update the rest of the fleet in?**

For a Claude Enterprise MCP tunnel with a setup-issued server certificate, three steps follow a setup run that corrects a domain or ID:

1. Apply the change on the first host.
2. Correct `.env` on each host that you added from the first one. If the tunnel ID is new, store a connect token on each of them too.
3. Copy the new certificate to those added hosts.

The certificate copy is what applies the change on the added hosts. Finish by testing the tunnel with a tool call. If the tunnel is a research preview tunnel in claude.ai, these steps apply only on release 3.0.0 or later.